**Q: Numeric and enum options have lots of values. How can the Claude Security plugin's config audit test them all?**

A: It reduces them first. The configuration interaction audit, stage 3 of the attack-surface-analysis skill in the Claude Security plugin for Claude Code, collapses non-boolean options into security-distinct value classes. Enums become value classes, and numbers become boundary and sentinel values such as zero, unlimited or empty.

With that reduction, the audit has a truth table for each enforcement point, the code location where a security check executes. Its instructions say the table is small "because real guards reference few options", so Claude is told to evaluate the table exhaustively.